**History and sandbox state: two retention rules**

Conversation history and sandbox state are kept on separate schedules in Claude Managed Agents (beta). The history of a session stays until you delete that session. Sandbox state, meaning files, installed tools and similar contents, is preserved for only 30 days. The count starts when the sandbox is created, and activity in the session doesn't extend it.